Membership exists at two levels in the Claude Admin API: the organization and the individual workspace. At the workspace level you can add a member, list members, update one or remove one. The shell commands for this are `ant beta:organization:workspaces:members` followed by `add`, `list`, `update` or `remove`, and `--limit` on that list caps the results. HTTP clients call `/v1/organizations/workspaces/{id}/members`, while SDK releases from August 26, 2026 on provide `client.beta.organization.workspaces.members` (Python spelling).